To stop an exam forecast from being mistaken for a predicted exam or for legal advice, the forecast has to open with a line that identifies it as study material. That line reads "STUDY NOTES — NOT LEGAL ADVICE", word for word, and it goes first whether the forecast appears in chat or in the saved file. A student who asks for its removal is not meant to get it removed, since it is treated as the output's identity; Claude may not omit, reword or move it. This rule belongs to the `exam-forecast` skill of the law-student plugin in Anthropic's claude-for-legal repository.